**Fable in the `/model` list**

Fable, a model offered in Claude Code's `/model` list, was changed in version 2.1.277 (September 18, 2026) to always appear there on the Anthropic API. After the change, one condition alone caused the entry to be greyed out: the settings of the user's organization had disabled Fable.